**`Imaging.CreateBitmapSourceFromHBitmap` in the Zoom Video SDK WPF sample**

`Imaging.CreateBitmapSourceFromHBitmap` is what the Zoom plugin's "UI Integration Guide for Zoom Video SDK Windows" recommends, for speed, in place of the WPF sample's MemoryStream PNG conversion (lines 384-395, medium severity). The same review has an info-level note on lines 493-527: the `WriteableBitmap` error bitmap draws no text, and `DrawingContext` is suggested for consideration.

```csharp
var source = System.Windows.Interop.Imaging.CreateBitmapSourceFromHBitmap(
    hBitmap,
    IntPtr.Zero,
    Int32Rect.Empty,
    BitmapSizeOptions.FromEmptyOptions());
source.Freeze();
```

Here `hBitmap` comes from `bitmap.GetHbitmap()`, and the guide releases it afterwards with `DeleteObject(hBitmap)` to prevent a GDI handle leak.